Dozens of one-line methods with empty braces fill the `MyDelegate` class in the Windows Video SDK example of the Zoom plugin, found in Anthropic's `knowledge-work-plugins` repository. One of them reads:

```cpp
void onCloudRecordingStatus(RecordingStatus status, IZoomVideoSDKRecordingConsentHandler* handler) override {}
```

Others include `onSessionNeedPassword`, `onUserShareStatusChanged`, `onCommandReceived` and `onSessionLeave(ZoomVideoSDKSessionLeaveReason reason)`. The program does nothing with these events. The stubs exist because all pure virtual methods have to be implemented, used or not, in any class derived from `IZoomVideoSDKDelegate`.